Keeping up with new rules involves watching regulatory developments, narrowing them by a materiality threshold, holding them up against a policy library, and following gaps and comment deadlines. Anthropic packaged that work for Claude as the Regulatory Legal plugin. For reviewing a launch under an internal framework, testing whether marketing claims are substantiated, and fielding risk questions from business teams, Anthropic's legal industry release supplied the Product Legal plugin.